**I assumed the only way to shrink an agent's history was to summarize it. Can the Claude API just drop the dead weight, like a file listing from forty turns back?**

It can. Summarizing is one option, but context editing removes stale material without summarizing anything. It is meant for agents whose context goes stale over many turns, as old tool results and completed thinking pile up.

Context editing clears tool results and thinking blocks based on thresholds that you can configure. An old file listing is the kind of tool result it targets, and clearing it keeps the transcript lean.

The summarizing approach is a separate feature called compaction, intended for conversations likely to reach or exceed the context window limit.